Kwame wrote checks for his Claude Code mod, a plugin whose code registers event handlers, and saved them as `handlers-check.ts`. When he ran the mod's tests, his file wasn't picked up.

The file name is the cause. `claude plugin test` runs every file under the mod's directory whose name ends in `.test.ts` or `.test.tsx`. Renaming the file to `handlers.test.ts` gives it a matching ending, and the next run includes it:

```bash
claude plugin test ./first-mod
```

The directory argument is optional and defaults to the current directory. When a test fails, the command exits with status 1, so Kwame can put it in a script or build step and have that step fail on a broken handler.